In her first week on a new team, a junior programmer is asked to refactor a reporting module. The company keeps many coding rules, and she cannot tell which few apply to this job.

The qodo-get-rules skill in the Qodo plugin for Claude Code does that selection. It uses semantic search, which matches by meaning, to fetch the coding rules most relevant to the current task. When code is about to be written, edited, or refactored, the skill queries Qodo's rules database and returns the applicable standards ranked by relevance. She therefore sees an ordered list tied to the refactor in front of her, and she can read the top entries first. To load the list herself before she begins, she runs:

```
/qodo-get-rules
```